An organization using the Claude API can have a network rule that blocks requests to a particular host, or one that requires approval before requests go to it. If a request includes a host covered by such a rule, the beta reference lists the resulting error as status 400 with the code `credential_host_restricted`, and its details arrive as a `BetaCredentialHostRestrictedErrorDetails` object.